If the customer being onboarded to Enterprise Frontier Safeguards (EFS) buys API access from the platform, the platform creates that customer's user profile through the API rather than in the Claude Console. The reason is a field that the Console is unable to set. Its name is `access_type`, written `AccessType` in C# and Go and `accessType` in Java and PHP.